**Q: I'm new here and want Claude to look things up online for my app. What will that cost me?**

The feature you want is the web search tool, a server-side tool that lets Claude run searches. On the Claude API its price is $10 USD per 1,000 searches, which works out to one cent per search. That fee is charged on top of token usage, so you also pay standard token costs for the content the searches generate. If your app triggers 5,000 searches in a month, the search fee alone is $50, and the tokens are billed separately at the rates of the Claude model you chose. Plan for both parts in your budget.